**Q: The proposed allocation beat the current one in the comparison. Can I read that as a sign it will do better going forward?**

No. The portfolio-rebalance-review skill in Claude for Financial Advisors treats its current-against-proposed comparison (Step 4b) as "history, not prediction," and tells Claude to say so plainly. How the proposed allocation would have behaved over a period that has already happened is not a claim about how it will behave.

The results are folded into the Before / After section of the drift analysis, alongside the allocation comparison already there. The same caveat has to be carried into the Step 5 rebalance rationale memo wherever that memo cites the comparison figures.